Contributors who know where and how to speak up, decisions that people can see and reach, discussions steered to the channel that suits them best, and proper handling of sensitive issues: these four outcomes become essential as the Model Context Protocol (MCP) community gets larger. They go by the labels consistency, transparency, efficiency and security, and together they form the motivation of SEP-994, the MCP communication guidelines SEP created on 2025-07-17.